**Less thinking, same amount of text**

Two quantities can shrink in a model's output: the reasoning it does and the answer it shows the user. A team that drops its setting from `high` to `low` may see the first quantity fall while the second barely moves. On Claude Opus 5 this result is consistent with how the setting works. The setting involved, the effort parameter, governs the amount of thinking, so lowering it does not reliably shorten the visible reply. An explicit length instruction in the prompt is the control for the visible part.